**Update Plugin (Plugins API)**

Update Plugin, `POST /v1/organizations/plugins/{plugin_id}`, is the Plugins API endpoint that selects which stored version of an organization-owned Plugin is served to the organization's members. Rolling back to an earlier version is a typical use. Calling it also pins the served version, and that pin cannot currently be undone through the API or in claude.ai. The Plugins API is available only to Claude Enterprise organizations, not to Claude Platform (Claude Console) organizations or to organizations with HIPAA readiness enabled.